**Structured outputs: a schema field for unfinished work**

Structured outputs return Claude's response as JSON that follows your schema, and they work with async tools on the Claude Messages API. An async call is answered first with `status: "running"` and completed later, and Claude can end its turn in between. A JSON response is therefore not always the final answer. Two safeguards are available. Add a field to the schema that states whether the work has finished, or look at your application's own list of running calls before accepting the response as final.